**Where does the MCP server get declared when the token comes from a grant instead of from me, and who has to approve it?**

With workload authorization grants, a beta feature of self-hosted Claude Managed Agents in which your server fetches an OAuth token for each agent, the declaration belongs on the agent. Declaring it on a session isn't the supported setup. Give the entry the MCP server's exact URL and its toolset, and leave the `auth` field out.

Approval comes from the authorization server that protects the MCP server. It has to allow your agent's ID for that MCP server and scope. If any subagents call the MCP server, each of their IDs must be allowed as well, for the same server and scope.